**Need a full Python example: Claude API generates a slide deck.**

Use the PowerPoint Agent Skill, Anthropic's pre-built capability for creating and editing presentations. With `client` already set up as your Python SDK client, this Messages API request asks `claude-opus-5-6` for five slides:

```python
response = client.messages.create(
    model="claude-opus-5-6",
    max_tokens=16000,
    container={
        "skills": [{"type": "anthropic", "skill_id": "pptx", "version": "latest"}]
    },
    messages=[
        {
            "role": "user",
            "content": "Create a presentation about renewable energy with 5 slides",
        }
    ],
    tools=[{"type": "code_execution_20260521", "name": "code_execution"}],
)
```

The `container` argument makes the latest Anthropic-managed `pptx` Skill available, and `tools` switches on code execution, which Skills require. The deck is saved as a file in the code execution container. Take its file ID from the response and download it with the Files API.